After months of use, the support agent that Gustavo runs on the Python Claude Agent SDK has piled up several hundred conversations in one project. He worries that opening the history panel will crawl, or that every refresh will send a request to the API, and he is considering a separate index to avoid both.

`list_sessions()`, the function that returns metadata for a project's stored conversations, is built to be light. It reads only file stats plus the head and tail of each transcript, so it stays fast even when the directory holds hundreds of files. It spawns no subprocess and makes no API call.

```python
from claude_agent_sdk import list_sessions

sessions = list_sessions(directory="/srv/support-agent")
```

For long histories Gustavo can also pass `limit` and `offset` to fetch more rows as the user scrolls. The function requires `claude-agent-sdk` v0.1.51 or later.